**Q: Max number of groups in Claude Enterprise? And a cap per person?**

An organization on the Claude Enterprise plan can have up to 1000 groups. A group is a collection of members, such as a team or department, and you can either build it by hand or have it synced automatically from your identity provider through SCIM. There is no cap per person, so a member can join any number of groups. Performance is the one caution: a member who belongs to more than 250 groups may find that things slow down. The 1000 figure is a limit on the organization, while the 250 figure is only a performance threshold for an individual member.